`compact-2026-01-12` is the beta required for compaction at a token threshold in the Claude SDK tool runner (itself in beta), and you must supply it when creating the runner, because the runner doesn't add it. The feature is switched on by an entry of type `compact_20260112` in the `edits` array of the runner's `context_management` request parameter. Once the conversation hits a token threshold that you can set, the API summarizes it. The runner automatically includes that summary in its later requests, letting the task continue beyond the context window.